**How is the `[elapsed 192s / 600s]` line built in the Claude Cookbook latency recipe? Do the brackets mean something to the API?**

The brackets only set the line apart from the prompt or tool result it follows. In "Multi-agent teams under latency pressure and budgets", the Python class `TeamClock(budget=None)` records `time.monotonic()` at start, and its `note()` method calls the one renderer:

```python
def clock_line(elapsed: float, budget: float | None = None) -> str:
    line = f"elapsed {round(elapsed)}s"
    if budget is not None:
        line += f" / {round(budget)}s"
    return f"[{line}]"
```

`clock_line(192)` returns `[elapsed 192s]`, and `clock_line(192, 600)` returns `[elapsed 192s / 600s]`. Whole seconds keep both numbers in the same unit, so the time left is one subtraction.